A patent license granted to only some recipients of a GPL-covered work can end up reaching all of them. If one transaction or arrangement involves both conveying the work and granting certain recipients a patent license for a specific copy of it, the grant extends automatically to everyone who receives the covered work and works based on it. The provision is part of section 11 ("Patents") of the GNU General Public License v3.0, the license text supplied for FFmpeg 7.0.2 in THIRD_PARTY_NOTICES.md of the anthropics/skills repository.